**Q: I've got a pile of IDs pasted in my notes from setting up workload identity federation and I can't remember which is which. Do the first few letters mean anything?**

They do. In the Claude API's Create Federation Rule example, each tagged ID has a prefix that shows what kind of object it identifies:

- `fdis_` is a federation issuer, as in `fdis_01SDCCSbTxrXDpWc1phhtcfK`. It goes in `issuer_id`.
- `svac_` is a service account, as in `svac_01SDCCSbTxrXDpWc1phhtcfK`. It goes in `target.service_account_id`.
- `wrkspc_` is a workspace, as in `wrkspc_01AbCdEfGhJkLmNpQrStUvWx`. It goes in `workspace_id`.
- `fdrl_` is a federation rule, as in `fdrl_01SDCCSbTxrXDpWc1phhtcfK`.

You send the first three in the body of `POST /v1/organizations/federation_rules`. The `fdrl_` value comes back as the `id` of the new rule. The issuer and rule prefixes both start with `fd`, so check the last two letters.